A system administrator installed every package that Claude Code's sandbox needs on an Ubuntu 24.04 server, yet developers connecting from Claude Desktop over SSH still read that the sandbox couldn't start. He has reinstalled the packages twice.

Having the dependencies doesn't guarantee a running sandbox. An SSH host that has them can still report `cannot_start`, the `reason` that Claude Desktop gives when the sandbox is turned on but isn't running. One example is Ubuntu 24.04 without an AppArmor profile for bubblewrap, so that profile is the thing for him to check on this server.

While the report stands, the session continues unless it is refused or the sandbox is required, shell commands run outside the sandbox, and the **Sandbox** row of `/status` reads **Off · can't start**. After changing the host, he should check the result in a new session.